**`$.ui.log` in Claude Code mods**

`$.ui.log` is a method of the mods API, which a Claude Code hook receives as its first argument, `$`. It adds a dim line to the transcript. Claude does not read that line, so logging leaves what Claude learns about a tool call untouched. The line is prefixed with the plugin's name, as in `my-mod: Claude is about to use Bash`.

```javascript
$.ui.log('Claude is about to use ' + e.tool)
```